Mei types `--base-url` on every `ant` CLI command for her astronomy club's observing-log summarizer. She had assumed that a saved sign-in, which the CLI calls a profile, could only be edited to change its workspace or organization.

`ant profile set` writes four more keys besides `workspace_id` and `organization_id`: `scope`, `client_id`, `base_url` and `console_url`. Storing the API host in the profile removes her repeated flag:

```bash
ant profile set base_url "$API_HOST_URL" --profile stargazing
ant --profile stargazing models list
```

With the latest version of `ant`, and unless a key or token is piped to the command, requests made with `--profile` ignore `ANTHROPIC_BASE_URL`. They go to `--base-url` when it is passed, otherwise to the profile's `base_url`, and to `https://api.anthropic.com` if the profile has none.